**A Claude Code problem that survives a clean configuration**

You launched Claude Code with a fresh `CLAUDE_CONFIG_DIR` and `--setting-sources user` from an empty directory, repeated the trigger, and the problem came back. That result rules out your user and project configuration. Two places remain to check. Your shell may hold environment variables, which can override settings, and managed settings still apply in a clean session. To see whether managed settings are in effect, run `/status` inside that session.